Remove Claude Opus 5.6 and the three Fable versions (Claude Fable 5, 5.1, and 5.2) from the 11 models that Claude Platform on AWS lists for the browser use tool, and seven remain. They are Claude Opus 5.5, 5, and 4.8; Claude Sonnet 5.6, 5.5, and 5; and Claude Haiku 5.5. Those seven are exactly the Messages API models listed for `browser_toolset_20260801` on Microsoft Foundry (hosted on Azure).